**Same session, different tools**

Two agents can share a sandbox and filesystem in a Claude Managed Agents (beta) session and still reach different external services. Suppose a researcher subagent declares the GitHub MCP server, while the lead agent was created with nothing more than `tools=[{"type": "agent_toolset_20260401"}]`. Only the researcher can call GitHub, because access follows each agent's own `mcp_servers` declaration. The term for this is agent-scoped MCP servers. Inline agents, which aren't saved and so declare nothing, follow another rule: they work with whatever MCP servers and tools the session's running agent has.